# Side by side: entering the same Google Cloud values in Claude Code and Claude Desktop

Both apps can reach Claude through one project on Claude Models on Google Cloud (Google managed), the service that Google operates on Agent Platform, formerly Vertex AI. They ask for matching information in different places. The Claude Desktop column describes manual setup on a single device.

| Item | Claude Code login wizard | Claude Desktop by hand |
|---|---|---|
| Where setup happens | The login prompt | Developer → Configure Third-Party Inference… |
| Provider label | Google Vertex AI | Inference provider set to Vertex AI, in the Connection section |
| Project | Enter the project ID when asked | GCP project ID field |
| Region | Enter `global` | GCP region field, which can be `global` |
| Credentials | Choose Application Default Credentials from `gcloud` | Exactly one credential source |

**Can one sign-in serve both apps?** Yes. Running `gcloud auth application-default login` creates Application Default Credentials, which the Claude Code wizard offers as an authentication choice. The file that this command produces is also accepted by the GCP credentials file path field on Claude Desktop's Vertex AI credentials card. Supply only that one source on the card.

**Does Claude Desktop need anything more?** It needs at least one Model list entry under Models. Enter the publisher model ID of a model that has been enabled in Model Garden, the Google Cloud console area where each model has a card.

**What should you keep on record?** Note the project ID and the region. Besides the two apps, the SDK clients request them too, including the `AnthropicVertex` client used to call Claude from your own code on the Google managed service.